**Q: Our load balancer picks between two Claude workspaces at random, and only one is linked to Acme, who hosts their own storage. Both return successful responses, so is that setup fine?**

It isn't, and the successful responses hide the problem. On Claude Platform with Enterprise Frontier Safeguards (EFS), a linked workspace is one created exclusively for a single customer. A workspace without that link still accepts Acme's requests, but it handles their data under its own encryption key, bucket, and retention settings instead of Acme's. Take the unlinked workspace out of the rotation for Acme, send all of their calls through the linked one, and include Acme's user profile ID on each request.